Renaming is unnecessary when an agent that customers already recognize starts running on Claude Managed Agents, Anthropic's beta feature. A gardening retailer with an agent called Sprout can leave that name in front and add a credit after it, producing "Sprout Powered by Claude". This follows one of the three allowed forms in the branding guidelines, written as "{YourAgentName} Powered by Claude" and meant for partners that have an existing agent name.